`bedrock-runtime` exposes Claude on Amazon Bedrock through the Bedrock Converse and InvokeModel APIs at `bedrock-runtime.{region}.amazonaws.com`. Applications call it with the `AnthropicBedrock` client or the Bedrock SDK, and they authenticate using AWS IAM (SigV4) or an Amazon Bedrock API key. To enable one of the beta features that Amazon Bedrock supports, a request names it in the `anthropic_beta` field of the InvokeModel request body.